Each Friday, a port authority's IT office wants a CSV describing every collection of Claude add-ons that staff draw from. The developer needs to know which columns are available.

The Plugins API, for Claude Enterprise organizations, calls such a collection a marketplace and returns it like this:

```json
{
  "type": "plugin_marketplace",
  "id": "marketplace_01VbNcMxZaSdFgHjKlQwErTy",
  "name": "engineering-tools",
  "owner": { "type": "organization" },
  "source": "github",
  "sync_status": "success",
  "last_sync_ended_at": "2026-09-10T22:15:03Z",
  "last_sync_read_sha": "9fceb02d0ae598e95dc970b74767f19372d61af8",
  "default_installation_preference": "available",
  "created_at": "2026-06-12T08:45:00Z"
}
```

The `name` column will read the same every week, because a marketplace keeps its name for its whole lifetime. Code that already flattens a plugin's `owner` can be reused, since a marketplace's `owner` has that same shape. The `source` column takes four values: `manual`, `github`, `gitlab` and `public_git`. Reading marketplaces takes an Enterprise Admin API key with the `read:plugins` scope.